Staring at an empty document, an engineer at a newsroom has finished analyzing what its headline-suggestion tool spends on the Claude API and doesn't know how to lay out the write-up.

The `/claude-api cost-optimize` workflow fixes the section order:

1. Scope, quality bar, baseline, platform, and pages fetched with dates
2. Token profile
3. Ranked shortlist, captioned "ranked by savings ceiling, not application order"
4. Proposed changes, one diff per cost lever
5. Levers skipped and why, including any dropped for platform availability
6. Next step or approvals needed

The last section holds a measurement budget ask, an eval prerequisite, or "no changes recommended". The section order and the shortlist's required columns are set, and the rest of the report's format is flexible.